**Thread streams and the stream-first ordering in Managed Agents**

A thread stream in Claude Managed Agents (beta) does not replay events that came before you connected. The event list has a gap of its own: immediately after `session.thread_created`, a workflow run thread's list can be empty, since the server writes the thread's first event later. Combine the two in this order:

1. Open the thread's stream.
2. List the thread's events.
3. Discard any streamed event whose `id` was already returned by the list (`ID` in C# and Go).